Getting to know a codebase before any change is made is the use Claude Code offers a dedicated permission mode for. In that mode, two kinds of action on your computer go through without a prompt: reads, and commands that the classifier model from auto mode reviews and approves. A permission mode sets what Claude may do unasked, and the one described here is `plan`.